`claude-haiku-4-5@20251001` is the model ID used throughout the Claude Academy course "Claude with Google Cloud's Vertex AI", which calls Claude on Vertex AI with the Anthropic Python SDK. The course assigns the ID to a variable right after creating the client:

```python
model = "claude-haiku-4-5@20251001"
```

Requests then pass `model=model` to `client.messages.create`, which saves typing the full string repeatedly in a notebook. Course participants are told to keep this model, since newer ones reject settings that later lessons teach, such as temperature and prefilled assistant messages.